**Q: The Code Modernization plugin commits its output to my repo as it goes, doesn't it?**

It does not. The commands of Anthropic's Code Modernization plugin for Claude Code never commit to your repository. They write their output to `analysis/` and `modernized/`, and committing those two folders is left to you.

One detail can look like an exception. When you run an uplift, one of the plugin's ways of building the modernized code, the uplift's working copy gets its own local history so that there is a reviewable diff. That history belongs to the working copy, and you still commit `analysis/` and `modernized/` yourself.